Enabling HIPAA readiness doesn't bring every Claude Desktop deployment under Anthropic's business associate agreement (BAA). In Claude Desktop on third-party (3P), where the organization chooses who handles model inference, two providers fall outside the BAA whether or not HIPAA readiness is on, so sessions running on them must contain no protected health information (PHI). Those providers are Claude Models on Google Cloud (Anthropic managed) and Claude Platform on AWS.